Checking a few frames before rendering, and then getting the result in two formats, MP4 and GIF, is the sequence described in a sample request on a Claude marketplace listing. Both steps are asked for in one plain-language sentence. The request is the example for previewing and exporting with Picsart Media Studio, a plugin for videos and images in Claude.